Before his first attempt at connecting a CI system's identity tokens to Anthropic, Daniel, a freelance DevOps consultant, has drafted a long request body with signing-key settings and replay options. He wonders how much of it he can delete.

Most of it, if the defaults suit him. With Create Federation Issuer (`POST /v1/organizations/federation_issuers`, beta, Claude API), which registers a trusted OIDC issuer for workload identity federation, two fields are enough:

```json
{
  "issuer_url": "https://token.actions.githubusercontent.com",
  "name": "github-actions"
}
```

The fields `jwks`, `check_jti` and `max_jwt_lifetime_seconds` are optional. The example response to this body shows `jwks.type` as `discovery` and `check_jti` as `true`, their defaults; the lifetime defaults to 3600 seconds. In discovery mode without a `discovery_base`, the issuer URL must be publicly reachable over HTTPS. Daniel needs an `org:admin` OAuth access token, because Admin API keys are refused.